**When the second agent must own the conversation**

Two developers at a language school are porting apps from the OpenAI Agents SDK to the Claude Agent SDK for Python. Helen's app sorts questions and sends each to a billing or scheduling specialist. Omar's app greets a student and then passes them to a tutor agent, after which the greeter must never run again. Both relied on `handoffs=[...]`.

Helen's app is a pure router, triage to specialist, so the difference is small. She can define the specialists as subagents with `AgentDefinition`, pass them in `ClaudeAgentOptions(agents={...})`, and let the main agent delegate through the `Agent` tool.

Omar's case needs more thought. A Claude Agent SDK orchestrator, the agent that delegates, gets results back and keeps control. Since his app depends on "agent B takes over and agent A never runs again", he should consider a thin Python dispatcher, meaning his own code chooses the agent, instead of LLM-decided routing.